Before adding any tool to Claude, Tomasz, who handles the online side of his mother's pottery business, likes to know exactly what comes with it and which outside service it talks to.

For Keyword Research for Etsy, a Claude marketplace plugin, the answer is one connector and five skills. The connector, the plugin's link to an outside service, is Makebox, and it connects to mcp.makebox.ai. Each skill handles one kind of task:

- compare-keywords weighs a list of keywords or tags.
- find-keywords produces keyword and tag ideas.
- keep-keyword-list manages the seller's saved list in MakeBox.
- learn-from-top-listings looks at how leading listings write titles and tags.
- niche-report studies a product niche.

Tomasz can match each of his mother's questions about her mugs and bowls to one of these five names.